A draft describing Nadia's payroll API has just appeared on her screen. One line says that the admin endpoints are reachable only from the office network, which stopped being true last spring. She is tempted to save it and correct it someday.

The draft comes from `/claude-security:threat-model`, a command of the Claude Security plugin for Claude Code that writes a threat model, a file for later scans to read. Choosing **Yes** saves it as `.claude-security/threat-model.md`. Nadia should check it before that choice, because a wrong statement can hide a vulnerability from a later scan.

Once an accurate version is saved, she makes sure that a scan reads it by naming the file in her request:

```text
/claude-security scan this repository, and read .claude-security/threat-model.md first
```

Between finishing the threat model and starting that scan, she enters `/clear`. If she wants patches from the scan, she commits the named file.